**Q: Should my switch statement throw on the default case when a Claude Compliance API cloud session has a product or status I haven't seen?**

Don't throw; pass the value through. New statuses and product surfaces ship over time, so a handler for `GET /v1/compliance/apps/sessions/remote` should accept unrecognized `status` and `product_surface` values and ignore fields it doesn't expect. Note that `product_surface`, which identifies the product that created the session, can also be `null`.

You can still branch on the known values. For `status` these are `pending`, `active`, `paused`, `archived` and `failed`; for `product_surface` they are `cowork_remote`, `claude_tag` and `claude_projects`. The remote session endpoints are available only to Claude Enterprise organizations, and coverage of some products is in beta.